**Reading, changing, removing or archiving one Managed Agents session on Amazon Bedrock**

Four operations act on a single existing session in the beta Claude Managed Agents API for Amazon Bedrock. To read it, send GET to `/anthropic/v1/sessions/{session_id}` (Get Session). To change it, send POST to that same path (Update Session). To remove it, send DELETE there (Delete Session). Archiving is the exception in path: it is a POST to `/anthropic/v1/sessions/{session_id}/archive`, the endpoint called Archive Session.